**Tasks not worth delegating in Claude Code**

Delegation can cost time: unless it is a fork of the conversation, a Claude Code subagent begins fresh and may have to collect context first, which counts against it when latency is a concern. A small, targeted edit is also a poor candidate for handing off. So is work you expect to refine over many exchanges, and so is a project whose planning, implementation, and testing draw on much of the same context. For all of these, keep the task in the main conversation.